**Q: What's an SCP, and why did our AWS admin mention one when I asked about banning long-term tokens for Claude in Amazon Bedrock?**

SCP stands for service control policy, a policy attached to a member account in AWS Organizations. It came up because the attachment point decides how far a Deny on long-term Amazon Bedrock bearer tokens reaches.

Attached to one IAM user, the policy blocks that user's tokens and no others. Attached to a member account as an SCP, it blocks the long-term tokens of every IAM user in the account, including users created afterward. The second option matters because the Amazon Bedrock console creates a new IAM user for each long-term token. In either place, the policy blocks using such tokens, not generating them.